**In my Anthropic federation rule for Azure, is `audience` the bare app GUID or the `api://` URI? I've seen both.**

Either can be right, depending on the Microsoft Entra token version. In Workload Identity Federation, the federation rule's `audience` must be identical to the token's `aud` claim, which makes the rule reject tokens issued for other applications.

For v2.0 tokens, `aud` is the client ID of the app registration that represents the Claude API audience:

```json
"audience": "<APP_ID>"
```

For v1.0 tokens, `aud` is the identifier URI you passed as `resource`, for example:

```json
"audience": "api://<APP_ID>"
```

Decode a token from your workload and copy its `aud` value exactly into the rule's `match` block.